Where a file generated by Claude lands on disk is up to your Ruby program. Pick the location yourself rather than reusing the name that the file carries in the Claude Files API. That chosen location is the first argument to `File.binwrite` when saving the output of `client.files.download`, a non-beta method in the Anthropic Ruby SDK from version 1.64.0.

```ruby
File.binwrite("output/result.bin", client.files.download(file_id).read)
```

The string `"output/result.bin"` is the developer's own `path`, and `file_id` names the file to fetch.